**Q: What exactly counts as the "next user message" that ends a turn-scoped system message? Do tool results count?**

They do. In the Claude Messages API, a system message with `clear_at: "next_user_message"` renders its text (the model receives it) only while no `role: "user"` message comes after it in `messages`. The test is the role, so a user message made up solely of `tool_result` blocks ends the rendering just as typed text does.

In a client-side tool loop, the message therefore stops rendering on the request that returns the next round of tool results. Assistant turns don't have that effect: a turn paused with `pause_turn`, or a server-side tool loop, adds no user message, so the text still renders on that continuation. The feature is in beta behind the `mid-conversation-system-clear-at-2026-08-21` header.